**Q&A: If my Claude app hides the model's thinking, does the reply get faster?**

*Our chat interface on the Claude API never shows thinking. Can we leave those tokens out of our latency budget?*

No. Thinking tokens are output tokens whether or not they are displayed. Producing fewer output tokens is one of the five ways to shorten a task, and thinking counts toward that total even when no user ever reads it. The other four ways are making fewer calls, shortening the time to first token, getting faster output, and spending less time outside the model.

*Will a different display setting at least get text on screen sooner?*

Do not count on it. The relevant measure is time to first visible output: the delay until the first thing a person or the application can use arrives, which is either the first text or the start of a tool call. When the model thinks first, that moment comes only after the thinking is done, whatever the display setting. It can therefore trail the response's very first token by many seconds. A display setting can even delay the first text.

*How should we calculate tokens per second?*

Output speed (OTPS, output tokens per second) describes how fast the response arrives between its first token and its last, and thinking tokens are part of it. Dividing only the visible text by that interval gives a different number that is not OTPS.

*Is there any change we can ship without timing it?*

None of the latency levers is free. Besides the display-setting case above, prompt caching can save too few seconds to notice, and reworking an agent loop can add seconds as well as remove them. Each one needs a measurement on your own workload.